**Q: My Claude Science code in the cloud can't reach a website I need. How do I open it up?**

Cloud-run code in Claude Science reaches only the sites that your plugins and settings allow, so the site has to be added. Go to Settings > Capabilities and add it there. On Team and Enterprise plans you can't do this step yourself; ask your admin to add the site.

Once it's added, wait a few minutes and then start a new chat.